**Custom prompt evaluation workflow for the Claude API: first steps**

A custom prompt evaluation workflow is a process a developer builds to measure how well a prompt performs with Claude. Claude Academy's "Building with the Claude API" course lays out how such a workflow begins. The developer first writes a solid prompt, then generates test data to check the prompt's performance. In the course's worked example, the prompt helps users write AWS-specific code, and the test data is a list of AWS-related coding tasks to feed into it.